IG Group's Data and AI transformation team, led by Olga Pirog, ran an experimentation program to assess generative AI use cases and technology partners. According to Anthropic's case study, Claude consistently outperformed the other AI providers that IG Group tested in this evaluation. Pirog said, "Claude could solve problems that other models could not." The team was particularly impressed by Claude's reasoning capabilities and its ease of use.